**Q: My understanding is that if we manage Claude Desktop from Anthropic's Enterprise Admin Console, our model traffic still goes to our own provider on Bedrock. Do I have that right? And how do the settings reach people's apps?**

You have it right. When Claude Desktop on third-party clouds is managed from the Enterprise Admin Console, model requests keep going to your organization's inference provider, whether that is on Amazon Bedrock, Google Cloud, or Microsoft Foundry. As for delivery, each person's app gets its settings when that person signs in. The console is an optional web tool that Anthropic announced in beta on September 8, 2026.